A team hosting Claude Managed Agents wants to hear about high-risk sessions, have future agents covered, and avoid being surprised when running work stops. Each goal matches a best practice for risk detection, the feature in which Claude reviews agent sessions daily. Setting up email delivers the notifications, and selecting all agents covers the ones built later. For the third goal, the team reads findings before enabling automatic pause, since pausing an agent stops the sessions it is running.